Students on a language-course website ask a Claude support chatbot how to change their subscription. The reply appears bit by bit on screen, the student clicks over to the billing page to follow it, and on returning finds the chat bubble empty.

The site is already streaming, meaning that it uses the Anthropic Streaming API and displays each chunk of text as it arrives. The developer skipped one step: saving the result. A Claude support chatbot that streams its answers should also include a mechanism that stores the full response, beyond showing the chunks.

With the complete text saved, the site can display it again when the student navigates back from the billing page. Saving is the last of the four streaming steps, after calling the Streaming API, handling chunks in the front end and displaying them on arrival.